**`@anthropic-ai/claude-agent-sdk`: the migration target for the legacy Claude Code SDK entrypoint**

`@anthropic-ai/claude-agent-sdk` is the package that Claude Code 2.0.25, released on October 21, 2025, told SDK developers to move to. That release removed the legacy SDK entrypoint and directed developers to this package for future SDK updates. The name reflects an earlier change: version 2.0.0, dated September 29, 2025, had renamed the Claude Code SDK to the Claude Agent SDK. A migration guide accompanied the removal at https://platform.claude.com/docs/en/agent-sdk/migration-guide.